**We'd like two overlays in our Zoom camera app, each loading a different URL. Can `drawWebView` be pointed at separate pages?**

It can't, for two reasons given in the Layers API reference of the Zoom plugin in Anthropic's knowledge-work-plugins repository. The webview that `drawWebView()` draws shows your app's home URL as configured in `zoomSdk.config()`. It is an off-screen rendering of the app itself, so the URL is not something you choose in the draw call. Beyond that, the Zoom Apps SDK's Layers API allows only one webview per rendering context (the immersive or camera view started with `runRenderingContext()`), and there is no multi-webview support.